**Q: Our `run_query` tool usually takes two seconds, but some queries run for ten minutes. Must I split it into a fast tool and an async tool for the Claude Messages API?**

One tool is enough. Nothing in a tool's definition marks it as async, so your application decides for each call whether to answer with a running result (a `tool_result` with `status: "running"`, followed later by the real output). You could, for example:

- answer every call of a slow tool with a running result,
- send a running result only if the tool hasn't finished after a few seconds, or
- let Claude choose through a tool input of your own, such as `run_in_background`.

The second option fits your mix: quick queries get an ordinary result and long ones go async. Declare the wait tool (`wait_20261101`) in `tools` from the conversation's first request.